An analyst at a retail chain counts the company's Claude groups for a monthly headcount slide. His script guesses that it has everything when a batch looks short, and he does not trust the total.

Guessing is unnecessary with the Claude API's List Compliance Groups endpoint, `GET /v1/compliance/groups`. Each response includes `has_more`, a boolean that states whether more records exist beyond the current result set, and `next_page`, the token to send as the `page` query parameter in the following request. Those two fields look like this when another page is waiting:

```json
{
  "has_more": true,
  "next_page": "cGFnZV90b2tlbl9leGFtcGxlXzE3MzQ1Njc4OTA="
}
```

His script should count the entries in `data`, repeat the request with `page` set to the `next_page` value while `has_more` is `true`, and stop once it is `false`. The token is opaque and should be passed along unparsed.